Calling the Claude Admin API from a terminal to list a Claude Enterprise (claude.ai) organization's groups means supplying the credential and the API version yourself. The command below reads an Enterprise Admin API key and a version value from shell variables:

```bash
curl https://api.anthropic.com/v1/organizations/rbac_groups \
  -H "anthropic-version: $API_VERSION" \
  -H "x-api-key: $ANTHROPIC_API_KEY"
```

Any cURL request for Enterprise user management follows this pattern: the key goes in `x-api-key`, accompanied by `anthropic-version`.